While reviewing Go code that edits context on the Claude API, compare the edit struct against the beta listed in the same request, since a mismatch is an easy mistake. A request that carries `BetaClearToolUses20250919EditParam` or `BetaClearThinking20251015EditParam` from the Anthropic Go SDK should not rely on `compact-2026-01-12`, which is the beta for compaction. Both clearing edits need `context-management-2025-06-27`:

```go
Betas: []anthropic.AnthropicBeta{"context-management-2025-06-27"},
ContextManagement: anthropic.BetaContextManagementConfigParam{
    Edits: []anthropic.BetaContextManagementConfigEditUnionParam{
        {OfClearToolUses20250919: &anthropic.BetaClearToolUses20250919EditParam{ /* ... */ }},
    },
},
```